**Getting only Claude's last message in Python tool use**

Sometimes a Python program cares only about Claude's answer after all tool calls have finished. Instead of iterating over each message, build a beta tool runner, which executes tools automatically, and take the last message with a single call, `until_done()`. In this example with `claude-opus-5-6`, `get_weather` is a `@beta_tool` function defined earlier.

```python
client = anthropic.Anthropic()
runner = client.beta.messages.tool_runner(
    model="claude-opus-5-6",
    max_tokens=1024,
    tools=[get_weather],
    messages=[{"role": "user", "content": "What's the weather like in Paris?"}],
)
final_message = runner.until_done()
for block in final_message.content:
    if block.type == "text":
        print(block.text)
```